**Three endpoints, one set of data handling terms**

Memory stores give a Claude Managed Agents agent information that survives across sessions. They are delivered through the Managed Agents API, and they remain in beta whichever model is used and whichever supported platform hosts the agent: the Claude API, Amazon Bedrock, Claude Platform on AWS, or Claude Models on Google Cloud (Anthropic managed). Release status is one property of the feature. Data handling eligibility is another, and it has two parts.

The first part is zero data retention, abbreviated ZDR. Memory stores are not eligible for it, except in the case of self-hosted Managed Agents under Legacy ZDR. Sessions are stateful resources, so a transcript stays in place after the agent finishes its work and persists until the developer deletes it.

The second part is HIPAA. Here the ineligibility applies to all Managed Agents sub-features. Memory stores are one of those sub-features, and they are not HIPAA eligible.

These terms are listed as applying to three endpoints:

| Endpoint | ZDR | HIPAA |
| --- | --- | --- |
| `/v1/agents` | Not eligible* | Not eligible |
| `/v1/sessions` | Not eligible* | Not eligible |
| `/v1/environments` | Not eligible* | Not eligible |

*Except for self-hosted Managed Agents under Legacy ZDR.

The two columns differ in that only ZDR carries an exception. The Legacy ZDR case concerns data retention and leaves the HIPAA status as it is.